**Design note: mapping SPIRE trust domains and namespaces to Anthropic resources**

Workload Identity Federation for the Claude API uses three resources: federation issuers, which tell Anthropic whose signing keys to trust; service accounts, which workloads act as; and federation rules, which match a token and target a service account. This note lays them out for an organization running several SPIRE trust domains.

**Issuers follow trust domains.** Every SPIRE trust domain has separate signing keys and a separate OIDC Discovery Provider, the helper that publishes those keys. We therefore register one federation issuer per domain. A rule's `issuer_id` names the issuer that owns the SPIFFE IDs the rule matches. For each domain, SPIRE Server's `jwt_issuer` has to agree with the registered URL, since disagreement there is the most frequent SPIRE-side reason an exchange fails.

**Rules follow our path schemes.** The layout of a SPIFFE ID path is the operator's choice, and `subject_prefix` must mirror the registration entries. Two common schemes apply to us:

- Kubernetes: `spiffe://<trust-domain>/ns/<namespace>/sa/<service-account>`, which spire-controller-manager's `ClusterSPIFFEID` resource emits by default.
- VMs and bare metal: `spiffe://<trust-domain>/host/<hostname>/<service>`.

**Width of a match.** We pick the narrowest option that fits.

| `subject_prefix` | Matches |
|---|---|
| Full SPIFFE ID, no `*` | One workload |
| `spiffe://prod.example.com/ns/inference/*` | All workloads registered under that namespace |
| `spiffe://prod.example.com/*` | The whole trust domain |

We avoid the last row. Namespace-level access gets a dedicated rule and a dedicated Anthropic service account per namespace, so no single rule grows to span several.